**Why can't Claude read the Excel file I attached in Chat? No preview either. IT mentioned we're on "Chat only."**

Office files depend on the virtual machine that Claude Desktop manages on your Windows device. In Claude for Government, when **Claude Desktop home** is set to **Chat only** on a current version of the app, that virtual machine isn't downloaded or started. Without it, Claude can't read Word, Excel, or PowerPoint files attached in Chat, and Chat can't preview them, so you open them in their own apps. Administrators can use **Chat only** for users whose devices don't yet meet the virtualization requirements for Cowork, the app's agentic workspace, and should reset it once the devices qualify.